**Q: I assumed the Crossbeam plugin for Claude is just a lookup tool for partner records. Is that all it's pitched for?**

It is pitched for more than lookup. The Crossbeam listing in the Claude marketplace gives three uses for the Crossbeam MCP Server, the component that links Claude to your Crossbeam partner and account data. First, it can enrich AI responses with real-time ecosystem context. Second, it can power smarter prioritization. Third, it can help you uncover co-sell opportunities. The listing adds that you can do this "without leaving your conversation," meaning the work happens inside the Claude chat itself. These are the listing's claims about what the integration is meant to support.